Many hours of total runtime, spread over multiple sessions, are typically needed to build all 200 features, and a single coding iteration can last 5-15 minutes depending on its complexity. Even the opening session takes several minutes while the agent writes out `feature_list.json` with its 200 test cases; it may look as if it has hung, but that is normal. These timing expectations come from the README for the Autonomous Coding Agent Demo, part of Anthropic's claude-quickstarts repository.